**Claude returned "create table", "load rows" and "build index" as one batch of custom tool calls. Step one failed. May I just abandon the other two?**

You may skip running them, but you must still answer them. The Claude Messages API leaves execution order to you, and for calls with ordering dependencies, running the batch sequentially and stopping at the first failure is a valid strategy. The condition is that every call you didn't run gets a `tool_result` with `is_error: true` and a brief explanation:

```json
{
  "type": "tool_result",
  "tool_use_id": "toolu_02",
  "is_error": true,
  "content": "Not executed: the preceding create_table call failed."
}
```

Send a matching block for the third call as well. All three results, including the one for the failed first step, go together in the next user message, each matched by `tool_use_id`.